`jq` and `yq` process JSON and YAML in cloud sandboxes of Claude Managed Agents (beta), and they are part of a wider set of shell tools pre-installed for `cloud` environments:

- Version control: `git`
- HTTP clients: `curl`, `wget`
- Archives: `tar`, `zip`, `unzip`
- Terminal multiplexer: `tmux`
- Fast file search: `rg` (ripgrep)
- Text streams: `sed`, `awk`, `grep`
- File comparison: `diff`, `patch`
- Editors: `vim`, `nano`